**Shopping by Supraise: how the plugin presents products**

Shopping by Supraise is a plugin in the Claude marketplace that lets Claude shop on a user's behalf across major US retailers. Its listing names Amazon, Walmart, Target and Best Buy, followed by "and more", and describes one place in which to compare prices, find gifts and pay on Supraise. The coverage is US retailers, and prices appear in USD.

A session begins with an ordinary request. The user asks for a specific product or for a gift idea, and Claude answers with real products gathered in one search. The results take the form of product cards, which are displayed directly in the chat. The cards carry four kinds of information:

- photos of the item
- the price from each seller
- ratings
- a short summary

Because the cards show what each seller charges, the price comparison happens within the conversation.

The next step takes place outside the chat. Every product opens its own page on Supraise, and that page is where the user chooses a size or a colour. Payment is made on Supraise as well, by one of four methods: a card, Apple Pay, Google Pay or the user's gift wallet.

Claude therefore handles the search and displays the cards, while the Supraise page handles the choice of variant and the payment.